"Invalid access token," says the response, although Kofi obtained the token seconds ago. He is writing a dashboard that shows a fitness coach's upcoming Zoom meetings, the coach authorized the app personally, and Kofi put the coach's user ID into the request path.

The path is the problem. Apps that use Zoom User OAuth, the Authorization Code flow for acting on behalf of an individual user, must write the keyword `me` in place of a `userId` in REST API paths. The authentication-flows guide in the partner-built Zoom plugin (Anthropic's knowledge-work-plugins repository) shows both forms:

```bash
# CORRECT for user OAuth
GET /v2/users/me/meetings

# WRONG for user OAuth — will return "Invalid access token"
GET /v2/users/abc123/meetings
```

Kofi replaces the ID segment with `me`, so his request becomes `GET /v2/users/me/meetings`.